**De-linking of thumbs up/down feedback**

De-linking is the step in which Anthropic separates thumbs up/down feedback from the user ID and customer ID of the person who sent it. For Anthropic's commercial products, such as Claude for Work, this happens before Anthropic uses the feedback. A second rule accompanies it: Anthropic does not combine the feedback with that user's other conversations with Claude. The conversation that was rated is still stored in full, for up to 5 years.